**AssistantMessage in the hosted server's stream**

An AssistantMessage is an SDK message holding the agent's output, as streamed by the Python Claude Agent SDK server in the "Hosting your agent" cookbook. Each one carries `content` (thinking, tool-call or text blocks), `model`, `parent_tool_use_id`, `error`, `usage` and `"type": "AssistantMessage"`. The `usage` object includes token counts such as those in this abridged example:

```text
event: message
data: {"content": [{"thinking": "...", "signature": "..."}], "model": "claude-sonnet-4-6", "parent_tool_use_id": null, "error": null, "usage": {"input_tokens": 7108, "cache_creation_input_tokens": 0, "cache_read_input_tokens": 0, "output_tokens": 0, ...}, "type": "AssistantMessage"}
```